**Q: In the "Claude with Amazon Bedrock" course on Claude Academy, `mcp_client.py` has an "MCP Client" and a "Client Session". Same thing?**

They are two separate components that work together inside `mcp_client.py`.

The Client Session is the actual connection to the Model Context Protocol (MCP) server. It is part of the MCP Python SDK, so you use it without writing it yourself.

The MCP Client is a custom class that you create in the course project. It wraps the session and exists to make the session easier to use. Your application code calls methods on the custom MCP Client class, and that class passes the work to the Client Session, which talks to the separate MCP server.